# Comparing the Three Advanced Video Helpers in the Zoom Meeting SDK

The Windows Meeting SDK guide `video-advanced.md`, part of the partner-built Zoom plugin in the anthropics/knowledge-work-plugins repository, describes three "Level 3" sub-helpers for advanced video operations. All three belong to `IMeetingVideoController`, and they differ in purpose, platform and getter.

| | `IMeetingCameraHelper` | `ISetVideoOrderHelper` | `ICameraController` |
|---|---|---|---|
| Purpose | Remote PTZ (Pan-Tilt-Zoom) camera control | Batch-setting the video order in gallery view | Controlling the local camera device |
| Platform | Cross-platform | Windows-only | Windows-only |
| Getter | `GetMeetingCameraHelper(userid)` | `GetSetVideoOrderHelper()` | `GetMyCameraController()` |

## What they share

Each helper is two calls away from `IMeetingService`. The app calls `GetMeetingVideoController()` on the meeting service to obtain the `IMeetingVideoController`, then calls the helper's getter on that controller.

## Where they differ

Only the remote camera getter takes an argument. `IMeetingCameraHelper` is obtained for one specific user, and it works only on remote participants who have granted permission. A null pointer from `GetMeetingCameraHelper` means that the user doesn't exist or doesn't have a controllable camera.

`ISetVideoOrderHelper` is useful for arranging participant videos in a specific layout. Since it is limited to Windows, the plugin's example compiles it conditionally, whereas the camera helper code has no such guard. In the code below, `meetingService` is the app's `IMeetingService` pointer.

```cpp
IMeetingVideoController* videoCtrl = meetingService->GetMeetingVideoController();
if (!videoCtrl) return;

// Cross-platform, tied to one user
unsigned int targetUserId = 12345;
IMeetingCameraHelper* cameraHelper = videoCtrl->GetMeetingCameraHelper(targetUserId);
if (!cameraHelper) return;

// Windows-only
#if defined(WIN32)
ISetVideoOrderHelper* orderHelper = videoCtrl->GetSetVideoOrderHelper();
if (!orderHelper) return;
#endif
```

Both returned pointers are checked for null before use.